**Q: I'm new to Claude plugins. Can anyone drop a plugin into the community repo on GitHub, or does it get checked before being listed?**

Plugins are checked first. The README of anthropics/claude-plugins-community, the repository of community-contributed plugins for Claude Cowork and Claude Code, states three things about every plugin that it lists. Each one has been submitted via claude.ai, has passed automated security scanning, and has been approved for distribution. The repository is a read-only mirror, with all changes coming from Anthropic's internal review pipeline. It is also deprecated, and the README tells users to find plugins at claude.ai/plugins instead.